A plaintext advisor in Claude Managed Agents (beta), such as `claude-opus-4-8`, is an advisor model whose mid-turn advice the client can read. It is valid only when the agent's own model is `claude-opus-4-8` or below. Agents on Claude Opus 5 and later, Claude Sonnet 5.5 and later, Claude Fable 5.2, Claude Mythos 5.2, Claude Fable 5.1, or Claude Mythos 5.1 pair only with redacted advisors, whose advice is hidden from the client.